**Worked Example: Orders, Stock and Invoices with Bling MCP**

A merchant who sells on several marketplaces has added Bling MCP, a plugin from the Claude marketplace. According to its listing, the plugin connects a Bling ERP account to Claude so that retail and online operations can be queried, managed and automated in natural language, with no code to write. Three sample requests show how the merchant's questions match the plugin's capabilities.

*Request 1: "Which sales orders are still open, and what is their status?"*
This falls under sales and orders. Bling MCP supports querying open sales orders, tracking order statuses and monitoring fulfillment across multiple marketplaces. Among the plugin's tools for this area are `getSalesOrder` and `createSalesOrder`.

*Request 2: "Are any items about to run out?"*
The question now concerns inventory management. Here the plugin lets the merchant check real-time stock balances across warehouses and identify items near stockout, the point at which no stock is left. The inventory tools include `getStockBalance` and `createStock`.

*Request 3: "Do I have NF-e invoices pending?"*
The last request belongs to invoicing and fiscal work, which the listing labels "Invoicing & Fiscal (NF-e)". The merchant can check pending NF-e invoices, verify the status of tax documents and monitor fiscal compliance. The tools `generateSalesOrderNfe`, `authorizeNfe` and `getNfe` belong to this area.

All three requests are plain sentences addressed to Claude, and each one concerns data held in the merchant's Bling account.